**`Killed` during a Claude Code install on Linux**

`Killed` is the message that a Linux shell shows when the `claude install` step of the Claude Code installer is terminated partway through. It usually means that the out-of-memory (OOM) killer ended the step because the system had no free memory left. Small VPS and cloud instances often run into it. The install script reports the cause and then exits with code 137. The shell's line looks like the one below, with a line number and process ID that vary by release and run:

```text
bash: line 183: 34803 Killed    "$binary_path" install ${TARGET:+"$TARGET"}
```